A customized `/metrics-review` skill in Claude Cowork, adapted from the version in the Product Management plugin, carries its author's metric definitions, segment order, and narrative format. It can be shared with teammates. Once it is shared, any PM can answer "why did this move" in that same structure, and the weekly readout stays consistent regardless of whose number is being explained.